**The one required setting for SDK-based compaction**

Switching history summarization on or off in the Anthropic Python SDK tool runner takes a single Boolean, and nothing else has to be supplied. When compaction triggers, which model summarizes and what prompt it receives can each be tuned with an optional field: `context_token_threshold`, `model` and `summary_prompt`. The mandatory Boolean is `enabled`, and all four belong to the `compaction_control` argument of `client.beta.messages.tool_runner` (SDK 0.74.1 or later).

```python
compaction_control={"enabled": True, "context_token_threshold": 5000}
```

The November 24, 2025 Claude Cookbook tutorial covering these fields recommends server-side compaction for Opus 4.6.